**Q: What do the "who can ask" options for Zoom AI Query mean in the Windows Meeting SDK, and how do I learn that one changed?**

The setting is a `MeetingAICompanionQuerySettingOptions` value that governs AI Query, AI Companion's Q&A about meeting content. Three of its values work as follows:

- `MeetingAICompanionQuerySettingOptions_WhenQueryStarted` lets all ask about discussions since the AI started.
- `MeetingAICompanionQuerySettingOptions_WhenParticipantsJoin` lets participants ask about discussions since they joined.
- `MeetingAICompanionQuerySettingOptions_OnlyHost` lets only the host ask questions.

Changes are reported to your `IMeetingAICompanionQueryHelperEvent` subclass through `onQuerySettingChanged(MeetingAICompanionQuerySettingOptions eSetting)`. The Windows example in the partner-built Zoom plugin (anthropics/knowledge-work-plugins) switches on `eSetting` for these three values and leaves a comment to handle other settings, so don't treat the list as complete.